Supplier background reports in a coffee importer's sourcing tool sometimes lose their early findings. The code continues an interrupted search but remembers only the most recent partial reply.

On the Claude API, `pause_turn` is the stop reason for a paused server-side tool loop, and a continued turn can pause again. Each continuation holds only new content, so leaving out an earlier paused response discards that work and can return a 400 error. A capped loop with the Python SDK appends every paused response in order:

```python
client = anthropic.Anthropic()
tools = [{"type": "web_search_20250305", "name": "web_search", "max_uses": 10}]
messages = [{"role": "user", "content": "Research coffee exporters in Rwanda"}]

for _ in range(5):
    response = client.messages.create(
        model="claude-opus-5-6", max_tokens=4096, messages=messages, tools=tools
    )
    if response.stop_reason != "pause_turn":
        break
    messages.append({"role": "assistant", "content": response.content})
```

The cap of five is this developer's choice, set like any retry limit. Any other stop reason ends the loop.